**Comparison: Traditional and AI-Native Engineering, as Quantium Describes Them**

Anthropic asked Justin Spratt, Executive, AI Partnerships at the AI and data analytics firm Quantium, what AI was actually changing in consulting. Across the Q&A, he contrasted an older way of building software with a newer one that he called AI-native engineering, in which engineers can spec, build and deploy agents in days. Every entry in the table reflects his account.

| Aspect | Earlier state | AI-native state |
|---|---|---|
| Direction | Traditional software engineering was giving way | Demand for AI-native engineers, and for consultants who can pair with them, was increasing |
| Quantium's own lifecycle | Waterfall | Spec-driven, a shift that came directly from how its engineers work with Claude day to day |
| Clients' delivery cycles | Not designed for AI in the loop | To be redesigned with Quantium's help as part of enterprise-scale Claude Code rollouts |

Spratt did not present the transition as finished. Firms face a workforce-retooling challenge, he said, and Quantium believed that consulting firms and systems integrators still needed significant skills uplift before they could build full agentic workloads.

For clients, he put the redesign ahead of the adoption. Quantium's rollout work helps a client rethink how it builds software, and his view was that once this strategy work is complete, adoption follows.

He also explained why the newer skills matter commercially. Demand for agents over the following two to three years looked exponential to him, and those agents need someone to build and manage them so that the client receives economic value. Spratt described this as a much bigger opportunity space than the one Quantium had operated in two years earlier, and he identified change management, not demand, as the constraint.